**Where changing values belong in a cached conversation**

Values that differ from call to call should travel in the most recent user turn of a Claude API conversation, with previous turns left untouched. Placed higher up, even a small edit such as an updated timestamp or a different tool set alters the bytes of the cached prefix, and the request pays to write the cache again. The boundary that matters is the prompt-cache breakpoint: whatever sits above that marker has to remain byte-identical for prompt caching to hit.